Rotating a fixed bearer token for an MCP (Model Context Protocol) server means overwriting the value held in the vault credential. Through the Claude API, the replacement can run from 1 to 8192 characters and can't include control characters. The update can't point the credential at another server, because `mcp_server_url` doesn't change. The request body for `POST /v1/vaults/{vault_id}/credentials/{credential_id}` is:

```json
{"auth": {"type": "static_bearer", "token": "ROTATED_TOKEN"}}
```

That is the `token` field in the `"static_bearer"` form of `auth`, on the beta Update a Credential endpoint.